A ticketing company is midway through replacing its login system. Samuel, the platform engineer, lists both systems for the company's Claude connector, with the old one on top, expecting Claude to try the second if the first doesn't work.

Claude won't do that. The list is the `authorization_servers` field in the remote MCP server's protected resource metadata, the document Claude reads to learn where users sign in over OAuth. The field must contain the authorization server's issuer URL. If it holds more than one, Claude uses the first entry and doesn't fall back to later entries. Samuel puts the primary issuer at the top:

```json
"authorization_servers": [
  "https://login-new.example.com",
  "https://login-old.example.com"
]
```

With this order Claude uses only the new system, so the second line gives the connector no backup.